**Worked example: predicting the judge's verdict on two RAG answers**

The Claude Cookbook's Retrieval Augmented Generation guide (July 2, 2024) recorded an end-to-end evaluation in which Claude 3.5 Sonnet judged answers written by Claude 3 Haiku against reference answers. Its rule reduces to two checks. Is all critical information from the reference present? Is any of it contradicted? Phrasing, ordering and extra detail do not count against an answer.

**Case 1: a release question.** The reference held three items:

- Date: May 10, 2024
- Release: Anthropic's prompt generator tool
- Location: the Developer Console

The generated answer used different words and contained the date, the tool and the location. Nothing was missing and nothing conflicted, so Claude 3.5 Sonnet marked it correct.

**Case 2: a streaming question.** The reference described the event flow of a Claude Messages API stream in five points:

1. `message_start` comes first.
2. Content blocks follow, and every block has start, delta and stop events.
3. `message_delta` events come after the blocks.
4. `message_stop` is the final event.
5. `ping` events may appear throughout.

All five points appeared in the generated answer, in essentially the same order. It also stated that `message_start` contains a Message object with empty content, which the reference had not mentioned. The first check passed because every point was covered. The second passed because the added detail contradicted nothing. Claude 3.5 Sonnet marked this answer correct as well.

In both cases a literal string comparison would have reported a difference, while the judge found the substance intact.